A platform architect has to choose among several AI tools that write code, and demos haven't settled the matter. Deepgram, a speech-model startup, opened DG2, its rebuild as an agentic company, with a real-world bake-off of Claude Code against other coding agents. Four things mattered most. The first was raw model quality on Deepgram's own Rust, Python and infrastructure-as-code codebases. The others were fit with existing internal tools, the agent's ability to verify its own work, and zero-friction access for every engineer. After Claude Opus 4.6 arrived, one of Deepgram's power users gave a personal verdict, quoted in Anthropic's case study: "The model is just better, full stop."